For the "How it works" page of a birdwatching trip logger, a hobbyist developer wants an accurate sentence about who does the clicking when Claude visits sighting websites, and what happens to the page text afterward.

The logger uses Claude's browser use tool (`browser_toolset_20260801`), a client-side tool. Anthropic does not run the browser actions; the logger's own automation performs them. Anthropic also does not retain page content beyond standard API handling.

The tool is eligible for zero data retention (ZDR), with one condition that belongs in any summary: restrictions apply to Covered Models. An accurate description therefore has three parts. The application operates the browser, page content is not kept by Anthropic beyond standard API handling, and ZDR eligibility holds subject to the Covered Models restrictions.